A user asks an application to archive a Claude Managed Agents session that has just reported `session.status_idle`, an event that arrives slightly ahead of the queryable status. The TypeScript client gives the status about 2 seconds to change, then archives only if it did:

```ts
let s
for (let i = 0; i < 10; i++) {
  s = await client.beta.sessions.retrieve(session.id)
  if (s.status !== 'running') break
  await new Promise(r => setTimeout(r, 200))
}
if (s?.status !== 'running') {
  await client.beta.sessions.archive(session.id)
}
```

If all ten reads return `running`, the code skips the archive so that the session can settle or the case can be escalated. This is the poll-before-archive pattern; open workflow runs need separate handling.